Dmitri administers a handful of Ubuntu workstations at an architecture studio. He has just fetched a key for a new package repository, and his habit is to check that a key is the expected one before his machines rely on it.

Claude Desktop on Linux (beta) has an optional verification step for this. The apt installation saves the signing key at `/usr/share/keyrings/claude-desktop-archive-keyring.asc`, and Dmitri can display its fingerprint before trusting it:

```
gpg --show-keys /usr/share/keyrings/claude-desktop-archive-keyring.asc
```

He then confirms that the output matches the Claude Desktop signing key fingerprint:

```
31DD DE24 DDFA B679 F42D 7BD2 BAA9 29FF 1A7E CACE
```

Dmitri compares all ten groups of four characters. Installation doesn't depend on this check, since verifying the download is optional.